An insurance app asks Claude to locate dents in car photos, then draws boxes on the original picture. Since the move from Claude Sonnet 4.6 to Claude Sonnet 5.6, the boxes land beside the damage, and the logs show no failures.

The likely culprit is the app's rescaling code, which maps the model's point or bounding-box coordinates onto the full-size photo using hard-coded image limits. On Claude Sonnet 4.6, Claude Sonnet 4.5, Claude Sonnet 4 and Claude Haiku 4.5, those limits were 1,568 pixels on the long edge and 1,568 visual tokens per image. Applying them to Claude Sonnet 5.6 can produce wrong coordinates without any error.

The fix is to update both constants to the Claude Sonnet 5.6 values: 2,576 pixels on the long edge and 4,784 visual tokens.